**Q: To pull Claude into a Slack thread, I just @-mention it like a coworker, yes?**

A: Yes. With Claude in Slack, the app Anthropic introduced on October 1, 2025, you add Claude to any thread by mentioning @Claude. Anthropic calls this thread participation, and it is one of three ways to use Claude in Slack, alongside direct messages and the AI assistant panel. Once mentioned, Claude drafts a response based on the context of that conversation, and you can review the draft before sharing it. In a public thread the draft is private at first, so you can also edit or regenerate it before your team sees it.